A real-estate listing site has Claude available through Google Cloud, and a Rust contractor has to connect its photo-caption editor. She asks the site's owner one question first: is this the offering that Google manages, or the one that Anthropic manages?

The answer decides the Cargo feature, because the Anthropic Rust SDK (in beta) has two for Claude Models on Google Cloud. The Google managed offering uses `vertex`, with the module `vertex`. The Anthropic managed offering uses `google-cloud`, with the module `google_cloud`. Both modules live in `anthropic::platforms`.

The owner says Google managed, so she runs `cargo add anthropic --features vertex` and builds the client:

```rust
use anthropic::platforms::vertex;

#[tokio::main]
async fn main() -> anthropic::Result<()> {
    let client = vertex::ClientBuilder::from_env()
        .region("global")
        .project("my-project")
        .build()?;
    Ok(())
}
```